A data analyst installed a plugin in Claude Code that approves shell commands for her, yet one command was refused, and a line of explanation appeared in her transcript only the first time. She wants to know whether the later silence means the rule went away.

It did not. Her session runs `sec-default`, the built-in mod that keeps a person's installed plugins from loosening permission verdicts on the `tool.check` event. When it holds a verdict over such a plugin, it tells the person once for each name and kind in a session, in both the transcript and the debug log:

```
The deny rule in your settings (<rule>) stands over <plugin>'s answer on this <tool> call (allowModsToOverrideDenyRules)
```

The wording does not reveal how the plugin differed. The line is the same whether the plugin's answer was looser or kept the decision under other words or another rule.